**Q: Can I move from `computer_20251124` to the non-beta computer use tool by swapping the version string?**

A string swap isn't enough. When the computer use tool left beta on the Claude API on August 19, 2026 as the `computer_toolset_20260801` toolset, upgrading an existing integration changed both the request shape and the tool handling.

The new toolset needed no beta header. It supported batch actions, meaning several actions in one turn, enabled `zoom` by default, and allowed per-member configuration through `configs`. It was available for Claude Fable 5, Claude Mythos 5, Claude Opus 5, Claude Sonnet 5, and Claude Opus 4.8.

The release didn't force an immediate move, since earlier beta versions remained available.